Sixteen companies serve as the starting point when someone asks about AI funding without naming firms: Aleph Alpha, Anthropic, Character.ai, Cohere, Databricks, Groq, Hugging Face, Magic AI, Mistral AI, OpenAI, Perplexity AI, Runway ML, Scale AI, Stability AI, Together AI and xAI. Together they form the AI / Machine Learning seed list of the funding-digest skill in the S&P Global plugin, found in the anthropics/financial-services repository.